# Shaping command output in the Anthropic CLI

Scripts rarely need a whole API response. The `ant` CLI trims output itself with `--transform`, which takes a GJSON path, a short expression that selects fields from JSON. The same idea appears in four forms.

**A single field.** On a list endpoint, `--transform id -r` prints each ID bare, one to a line. That is the input format `xargs` expects, so the output can drive another command directly.

**A smaller object.** Braces select several fields. The following prints one JSON line per version of the Managed Agents agent whose ID is in `$FIRST`, with nothing except `version` and `created_at`:

```sh
ant beta:agents:versions list --agent-id "$FIRST" --transform '{version,created_at}' --format jsonl
```

**A failure.** Errors have a parallel flag, `--transform-error`, which applies a path to the error output just as `--transform` does on success. Requesting an invalid agent ID this way reduces the error body to its message:

```sh
ant beta:agents retrieve --agent-id bogus --transform-error error.message -r
```

**A stream of events.** On `ant beta:sessions:events stream`, the transform `'{type,text:content.#(type=="text").text,err:error.message}'` with `--format jsonl` flattens every session event into three keys. The interactive session loop (`ant` 2.14.1 or later, with `jq`) holds that stream on a file descriptor, pulls lines with `while IFS= read -r -u "$stream" event`, and branches on `jq -r .type`. It prints `text` for `agent.message`, prints `err` for `session.error`, and breaks on `session.status_idle` or `session.status_terminated`. Here the transform prepares each line, and `jq` still does the per-event reading.